# Isolation and messaging in MCP Apps

An MCP App is an interactive HTML interface that a Model Context Protocol (MCP) server supplies and a host application displays inside a conversation. Since the host may be showing code from a third party, the design separates two matters: what the app is kept away from, and the single channel it may use.

The separation comes from a sandboxed iframe, which isolates the app strongly from the host application. Inside the sandbox the app cannot access the parent window's DOM, cannot read the host's cookies or local storage, cannot navigate the parent page, and cannot execute scripts in the parent context. The sandbox is designed to stop an app from escaping to reach the host or user data.

The channel is the postMessage API, which carries all communication between app and host. The host decides which capabilities are available to the app. It might limit the tools that an app can call, or it might turn off the `sendOpenLink` capability.

Messages on that channel follow a dialect of MCP that belongs to MCP Apps. Like the core protocol, the dialect is built on JSON-RPC, but its transport is postMessage where core MCP would use stdio or HTTP. Some messages are common to both, `tools/call` being one. Others exist specifically for apps, such as `ui/initialize`.

On the host side, the MCP Apps SDK packages this work in its App Bridge module. App Bridge renders apps in sandboxed iframes, passes messages, proxies tool calls and enforces security policy. The `basic-host` example in the modelcontextprotocol/ext-apps repository demonstrates the integration.